# Choosing the Event for Each Part of a Zoom Video SDK Web Interface

Several parts of a Zoom Video SDK for Web interface are updated from a specific event. This guide pairs five of them with the event that the Zoom plugin's event-handling examples use. Functions such as `showRecordingIndicator()` are the app's own interface code in those examples.

**A recording indicator** belongs on `recording-change`, which reports cloud recording state through `payload.state`. Values include `'Recording'`, `'Paused'` and `'Stopped'`. The example shows the indicator only for `'Recording'` and hides it for anything else, so a paused recording displays none.

**A consent dialog** belongs on the similarly named `individual-recording-change`. That event concerns individual recording consent and carries `state` and `userId`. A state of `'Ask'` means the host is asking for consent.

```javascript
client.on('individual-recording-change', (payload) => {
  const { state, userId } = payload;
  if (state === 'Ask') {
    showRecordingConsentDialog();
  }
});
```

**Chat controls** follow `chat-privilege-change`, fired when the host alters the chat privilege. Read `chatPrivilege` from the payload, where values include `ChatPrivilege.NoOne`, `ChatPrivilege.EveryonePublicly` and `ChatPrivilege.All`.

**Camera, microphone and speaker lists** follow `device-change`, raised when a device is plugged in or removed. The example handler accepts no payload and asks `stream` for fresh lists.

```javascript
client.on('device-change', () => {
  updateCameraList(stream.getCameraList());
  updateMicList(stream.getMicList());
  updateSpeakerList(stream.getSpeakerList());
});
```

**A network warning** follows `network-quality-change`. Its `userId` names the user, `type` is `'uplink'` or `'downlink'`, and `level` is a 0–5 score (0 unknown, 1 bad, 5 excellent). The example warns when `level <= 2`, a test that also includes the unknown level.